**`access_type` on Update User Profile**

`access_type` is an optional body parameter of the Claude API's Update User Profile endpoint, `POST /v1/user_profiles/{user_profile_id}`. Its type is `UserProfileAccessType` or null. When the request includes it, the value replaces the access type stored on the user profile, the record of an entity that a platform serves through the API. When the request omits it, the stored access type is left unchanged, so an update to other fields has no need to repeat it.